**Which beta header goes with the Claude Tag API calls for a Bundle's service credentials? And who can use them?**

The header is `experimental-claude-tag-2026-10-21`, and the endpoints require it. On December 22, 2026, the Claude Tag API gained the ability to manage a Claude Tag Bundle's service credentials. The endpoints launched in beta for Claude Enterprise organizations.

For authentication, check the scopes on your existing Enterprise Admin API keys. One that already holds the `write:claude_tag` scope can make these credential changes. To summarize the conditions: a Claude Enterprise organization, the `experimental-claude-tag-2026-10-21` beta header on the request, and an Enterprise Admin API key with `write:claude_tag`.